An in-house counsel reads the gap status report first thing in the morning, before a full day of meetings. She needs to separate what could draw a regulator's attention from what is still only proposed.

The gap-surfacer skill in the regulatory-legal plugin of Anthropic's claude-for-legal repository is written for that reader. It treats entries whose `gap_type` is `watch` (forward-looking items with no obligation yet) or `comment-decision` (a pending choice about filing a comment) as tracking artifacts for pre-rule items, not as compliance gaps. Claude is told to surface them in their own bucket of the status report. The aim is that counsel reading at 7am can tell at a glance which items are "fix this before a regulator notices" and which are "keep an eye on this."